One launch on this week's list is too involved for a short entry. Mei, an associate counsel, expects the weekly scanner to write up a complete analysis in place, and she is surprised to learn that it hands the job elsewhere.

This is the design of Launch Radar, the Claude Managed Agent template in anthropics/claude-for-legal that triages upcoming launches into a weekly radar memo. When a launch needs a full legal review memo rather than a radar entry, the orchestrator does not draft that memo inline. It emits a `handoff_request`, a request to pass the work on, addressed to the `launch-review` skill. That skill runs in a fresh session, separate from the scan. The script `scripts/orchestrate.py` routes the request, so the full review memo Mei wants comes from `launch-review` and not from the radar itself.